**Q: Ways to participate in the MCP project? Short list, please.**

The Model Context Protocol (MCP) roadmap, last updated 2026-11-16, names four:

1. Join a Working Group (WG) or Interest Group (IG), starting from the Working and Interest Groups page and the community channels.
2. Propose or comment on a Specification Enhancement Proposal (SEP), after reading the SEP guidelines.
3. Start an experimental extension. SEP-2133 allows any WG or IG to experiment in an `experimental-ext-` repository ahead of a formal SEP.
4. Contribute directly to the specification, SDKs or tooling, as described in the contributing guide.

The third route belongs to the groups, since SEP-2133 grants it to WGs and IGs.